Final-answer format, meaning the shape a prompt requests for an agent's closing reply, moves a Claude agent's cost far more than its accuracy. Anthropic measured this on an earlier model with a small agent that triages bug reports, three runs per format. One line cost $0.49 USD per run, two lines cost $0.57 USD, and a memo with six headed sections cost $1.40 USD. All three were 78% to 85% correct, within run-to-run noise. A prompt should request the answer that someone will actually read.